`vertex-raw-predict` sets two syntax rules on a self-hosted Claude Managed Agents server whose model gateway accepts the `rawPredict` format of Claude Models on Google Cloud (Google managed). The `url` must end in `/{model}:rawPredict`, and no `model_map` value can contain a colon.

```yaml
inference:
  provider: gateway
  gateway:
    url: "https://llm-gateway.example.com/v1/projects/my-project/locations/global/publishers/anthropic/models/{model}:rawPredict"
    format: vertex-raw-predict
    model_map:
      claude-opus-5-6: "claude-opus-5-6"
      claude-sonnet-5: "claude-sonnet-5"
```

The `credentials` block needs no edit for this format. The server sends the gateway's own credential and gets no Google credential.